Serval includes background agents alongside the agent that answers employee requests in chat. Per the Claude Marketplace listing for Serval, a service management platform powered by Claude, these background agents do three things: they find issues in the customer's environment, trace root causes, and draft remediations. The listing gives their aim as "Fix problems before they become tickets."